**`workflow_run_open` when archiving or deleting a session**

`"workflow_run_open"` is a value that `error.details.error_code` can hold when Claude Managed Agents (beta) refuses to archive or delete a session. While a workflow run, the execution of an agent-written program, is open, either request might return 400 whatever the session's status. It might also succeed, so neither outcome is guaranteed. The recommended sequence is to ask the agent to stop its runs, or wait until each one has ended, and then send the archive or delete request once the session is `idle`.